`BetaManagedAgentsWebFetchToolConfigParams` and `BetaManagedAgentsWebSearchToolConfigParams` configure the `web_fetch` and `web_search` tools of a Claude Managed Agents agent, one class per tool. Both are beta classes in `Anthropic\Beta\Agents`. Building one with `enabled: false` and placing it in the agent toolset's `configs:` array disables that tool. Either tool should be enabled only when the job as described needs the web. The calls are written for Claude PHP SDK 1.0.0+.

```php
use Anthropic\Beta\Agents\BetaManagedAgentsAgentToolset20260401Params;
use Anthropic\Beta\Agents\BetaManagedAgentsWebFetchToolConfigParams;
use Anthropic\Beta\Agents\BetaManagedAgentsWebSearchToolConfigParams;

$toolset = BetaManagedAgentsAgentToolset20260401Params::with(
    configs: [
        BetaManagedAgentsWebFetchToolConfigParams::with(enabled: false),
        BetaManagedAgentsWebSearchToolConfigParams::with(enabled: false),
    ],
);
```